Async tools on the Claude Messages API leave Claude active while a slow tool is still running. During that time, a supported model such as Claude Opus 5.5 can do three kinds of things: call the other tools that the application provides, tell the user what's happening, and answer the next message that the user sends. The application makes this possible by answering the slow call right away and sending the tool's actual result in a later message.